**Decision guide: which check fits which change to the healthcare contracts engine**

The `verify` skill in the anthropics/healthcare repository covers the contracts skill directory (`skills/contracts/`) and the documents MCP server (`servers/documents/`). It tells Claude to verify changes end-to-end by driving the stdio MCP server, and it prescribes different checks for different kinds of edit.

**You edited a SQLite view or trigger.** These are dropped and recreated each time the database opens, so existing databases pick up the edit for free.

**You dropped a column.** That is breaking: it needs a `SCHEMA_VERSION` bump and forces every user to delete their database. For either kind of schema change, open the real database read-only afterwards and check that `PRAGMA user_version` did not move.

**You touched concurrency.** A single run is not enough. Race at least 16 servers started with `&` under `/bin/bash`, on a fresh database and on a warm one, for at least 60 trials each. Avoid zsh, whose backgrounding under the CC sandbox emits bogus `nice(5)` failures.

**You touched a tool's inputSchema.** Run `bun test`; `servers/documents/test/schema.test.ts` guards against draft-07 JSON Schema output.

**You changed an agent's tool list.** Spawn a real agent:

```
claude --plugin-dir <plugin> -p "spawn subagent_type 'healthcare:documents-reader-cli' …" --allowedTools Agent
```

**You edited prose** in SKILL.md or `agents/documents-reader-*.md`. No cheap harness exists for this. Confirm that tool names match the server's `tools/list` and that referenced file paths exist. If the protocol changed, also drive at least the mechanical tool calls that the prose mandates, exactly as written.